A support lead at a furniture retailer built an assistant that looks up passages from the company handbook and pastes them into the prompt. Some answers come back completely wrong, and when she inspects the prompts, the pasted passages have little to do with the question.

Her setup is a RAG (Retrieval Augmented Generation) pipeline, and the step to examine is text chunking, meaning how the documents are broken into pieces. The Claude Academy course "Claude with Amazon Bedrock" ranks chunking among the most critical steps in building RAG. A poor strategy inserts irrelevant context into prompts, which can lead to completely wrong answers.

She should judge her chunks by two goals: each one should maintain semantic coherence, and each should provide useful context when retrieved. Her options for dividing the text are size-based, structure-based and semantic-based chunking.